**Briefing for approvers: before you click Allow**

You have joined the rota that answers confirmation requests from our agent. It runs on Claude Managed Agents (beta, `managed-agents-2026-04-01`) with async tools, meaning that it calls tools from scripts. Here is what a request in your queue tells you.

**The agent has not stopped for you.** Only code that needs the result of the pending call must wait. The agent, its other scripts and the remaining calls in the same script can continue, though the server can delay a call.

**The queue does not fix the order.** If you allow the second request first, that call can start while the first is still waiting. When one step depends on another, take care over which you allow.

**Your view can go stale.** While a request sits with you, other calls can rewrite files, switch the shell's working directory and change its environment variables. Allowing a call approves its input. It does not approve the files or shell state that the call will read, so a command that looked harmless on arrival may act on different content when it starts.

**Silence is not a refusal.** Before you answer, the agent can achieve the pending call's goal by another route. Refunds show the stakes: when the agent asks a person to approve one and goes on working, the payment can go out unanswered unless something else is holding it back.

If you find that an action happened before you replied, report it to the engineers with the request that was pending.